**Fix the web setting in two places, then resume**

One outdated web tool setting calls for two corrections in the Claude Managed Agents beta. The stalled session is repaired by updating its tools. The agent also needs an update, because that is how later sessions start from the right configuration. This situation arises when a `web_search` or `web_fetch` setting that the API once accepted fails the check made at the tool's first initialization, leaving the session `idle` after a `session.error` event. With both updates made, the developer continues the session by sending a new `user.message`.